`whiteboard-status-change` and `peer-whiteboard-state-change` are the two whiteboard events of the Zoom Video SDK for Web. The former fires when whiteboard status changes and passes a `WhiteboardStatus` value. The latter fires when a peer's whiteboard state changes, with a payload of `action`, either `'Start'` or `'Stop'`, and a numeric `userId`. The Zoom plugin for Claude gives these signatures:

```typescript
client.on('whiteboard-status-change', (status: WhiteboardStatus) => {});

client.on('peer-whiteboard-state-change', (payload: {
  action: 'Start' | 'Stop';
  userId: number;
}) => {});
```